Claude Platform opens Claude models to application code. The models it serves are the same ones that run in claude.ai and in Claude Code, reached programmatically instead of through those products. Two building paths exist. On the Messages API, the developer calls the models directly and runs their own agent loop. With Claude Managed Agents, the loop, the tools and the sandbox are run for the developer. A service that turns uploaded invoices into structured JSON, or an agent that triages a support queue each night, is the kind of project built this way.